**Q: My Python `@tool` uses `{"latitude": float, "longitude": float, "hours": int}`. I assumed Claude could drop `hours` as long as I read it with `.get()`. Is that right?**

No. In the Claude Agent SDK for Python, the simple dict schema, which maps names to types, requires every key, so `hours` is mandatory there. To make it optional, switch to the full JSON Schema form that `@tool` also accepts, keep `hours` out of the `required` list, and then read it with `args.get()` so that a default applies.

```python
from claude_agent_sdk import tool

@tool(
    "get_precipitation_chance",
    "Get the hourly precipitation probability for a location",
    {
        "type": "object",
        "properties": {
            "latitude": {"type": "number"},
            "longitude": {"type": "number"},
            "hours": {"type": "integer"},
        },
        "required": ["latitude", "longitude"],
    },
)
async def get_precipitation_chance(args):
    hours = args.get("hours", 12)
    return {"content": [{"type": "text", "text": f"Next {hours} hours: ..."}]}
```